The suggested prompt for finding cloud cost anomalies in Claude Cowork reads:

```
Compare this month's AWS costs to the trailing three-month average by service and tag:team. Flag any line more than 20% over trend, trace each to the workload or change behind it, and write the cost-anomaly report with an owner and recommended action for every item. Put a one-line summary for the infra channel at the top.
```

It is sent with the working folder selected, which holds the billing CSV, the tag-to-team mapping and last month's report. The output is a report in which every flagged item has an owner and a recommended action.